Ben owns a small chain of climbing gyms and wants to know what members complain about most. He has half-filled feedback forms, a survey export full of typos and comment cards that he typed up from handwriting. He has blocked out a weekend to get it all into tidy columns first.

That cleanup is unnecessary for feedback analysis in Claude. Claude handles messy data, including mixed formats, incomplete fields, typos and handwritten notes that have been transcribed. Feedback does not need perfect columns before upload.

Ben can add the files as they are, using the (+) button in the chat bar or by dragging them into the chat box area, and ask which themes recur. His weekend is better spent collecting comprehensive feedback, such as the cards from the location he hasn't visited yet.